**Error: budget larger than the context window**

```text
`thinking.budget_tokens` should not exceed maximum possible tokens in the context window.
```

A Claude API request gets this 400 `invalid_request_error` when it sends the interleaved thinking beta (`interleaved-thinking-2025-05-14`) and its extended thinking budget, `budget_tokens`, is bigger than the model's context window. Lower the budget until it matches the context window size or falls below it.